# How `org:admin` access tokens get renewed

Access tokens for the Workload Identity Federation (WIF) endpoints of the Claude Admin API expire. Who obtains the next one depends on how the first was obtained.

**A person at a terminal.** A token from `ant auth login` is short-lived, and 401 responses are the signal to refresh it:

```bash
export ANTHROPIC_AUTH_TOKEN=$(ant auth print-credentials \
  --profile admin --access-token)
```

Should 401s persist, the original `ant auth login` command is repeated, followed by this export.

**A federated workload using the Anthropic SDK or the `ant` CLI.** The workload holds an identity token (a JWT) and leaves the exchange to the client. The first request triggers the exchange. Ahead of expiry, the client rereads the identity token and exchanges again. The SDK learns its federation settings from environment variables or explicit constructor arguments. The CLI reads the same variables or takes `--federation-rule`, `--organization-id`, `--service-account-id` and `--identity-token-file`.

**A workload that runs several `ant` commands.** Flags and variables cause a fresh exchange on every command. This collides with a default: Anthropic accepts an identity token bearing a `jti` claim just once, and GitHub Actions tokens include that claim. The first command succeeds, and a later one that presents the same token is rejected. Such jobs should use a federation profile, which keeps the access token cached from one command to the next.

**A workload using curl.** No client library is involved, so the script trades the JWT for a short-lived `org:admin` bearer token through the standard federated token exchange, then places it in the `authorization: Bearer` header of its requests.